**Profiling a Claude workload before testing model and effort combinations**

Before paying to evaluate combinations of Claude model tier and effort level, a team cutting an app's cost with an eval first asks three questions. What share of the tokens is output? How many turns does each task take? How much does the workload react to a different effort setting? The step that gathers these signals, ahead of all spending on the model × effort grid, is called the round-0 diagnostic.